**When the `anthropic.messages.create` span ends for a stream**

`anthropic.messages.create` is the CLIENT span that the Claude Python SDK (the `anthropic` package) emits through OpenTelemetry for a Messages API request. A span is one timed step in a trace. On a streamed request, this span stays open past the arrival of the response headers and ends only when the stream has been read to the end or closed. Its duration therefore equals the wall-clock time of the whole response. SDK tracing is in beta, so span names and attributes can change between versions.